Teams that want Claude API calls from Python to appear in their observability platform can collect one span per request, where a span is the trace record of a single operation. The Anthropic Python SDK creates these spans for the requests it sends. The condition is that the application has registered a tracer provider from OpenTelemetry.